**Our team mostly meets on Google Meet and Teams. I assumed the Fireflies connector for Claude only covers Zoom calls that have already ended. Is that right?**

No, on both counts. The Fireflies connector gives Claude your Fireflies meetings from Zoom, Google Meet, Microsoft Teams and more, and it includes meetings that are still in progress. According to its Claude marketplace listing, the material Claude receives covers full transcripts with speakers and timestamps, AI summaries, action items, soundbites and meeting analytics. Your Google Meet and Microsoft Teams calls in Fireflies are therefore in scope alongside Zoom calls, provided they are meetings you can already access in Fireflies.